Always-on thinking describes Claude Opus 5.6, Claude Sonnet 5.6 and Claude Opus 5.5 on the Claude API: their internal reasoning cannot be turned off. A request from the Anthropic Go SDK therefore needs no `Thinking` field, and sending the adaptive union is equivalent to leaving it out. Disabling thinking with `OfDisabled` returns a 400, as does setting a token budget with `ThinkingConfigParamOfEnabled`.

```go
params := anthropic.MessageNewParams{
    Model:     "claude-opus-5-6",
    MaxTokens: 16000,
    Messages: []anthropic.MessageParam{
        anthropic.NewUserMessage(anthropic.NewTextBlock("How many r's in strawberry?")),
    },
}
```